**Two blog posts give different word counts for "1M tokens" on Claude, 555k and 750k. Which author is wrong?**

Both can be right, because the figure depends on the tokenizer, the component that divides text into tokens. Claude Opus 4.7 introduced the current tokenizer, on which 1M tokens comes to roughly 555k words, or about 2.5M Unicode characters. Models that came before it fit around 750k words into the same 1M tokens.

The author quoting 750k was describing those earlier models, and the one quoting 555k was describing the current tokenizer. Check which model you are sizing documents for before borrowing either number. A further published estimate puts 200k tokens at roughly 150k words. All of these figures are approximate.